**Q: Suppose someone flips the scoring on cost so the bigger number wins. What gives it away in the totals?**

Nothing in the arithmetic does, according to the trade-study-report skill in the Claude for Manufacturing plugin. The table looks completely normal: every cell is populated, every total computes and the ranking is internally consistent. It then recommends the most expensive option with full confidence. Only checking the stated direction (lower is better or higher is better) against what was actually computed catches the error. The skill says the failure mode isn't confusion about which direction is correct. It is a scoring convention entered backward in a spreadsheet cell and never checked again, which is why Claude is told to state every criterion's direction first.